The setup code in Lucia's hotel-booking app runs, yet tapping "Chat with reception" leaves the guest on the same screen. She has configured the chat service but has written nothing that puts it on screen.

The missing step in the Zoom plugin's Contact Center iOS patterns is `fetchUI`. Each service (chat, video and scheduled callback) has this method, and it passes a view controller, the object representing the screen, into a closure. That value is optional, so the patterns unwrap it with `if let vc` before pushing it onto the navigation stack:

```swift
chat.fetchUI { vc in
    if let vc { self.navigationController?.pushViewController(vc, animated: true) }
}
```

Here `chat` comes from `ZoomCCInterface.sharedInstance().chatService()`. When Lucia later adds video or booked callbacks with the Zoom Contact Center iOS SDK, `video.fetchUI` and `scheduled.fetchUI` take the same closure.